**In what order should an export job call the Compliance API to get every attachment from a chat?**

Collect IDs first, then download. The Compliance API for Claude Enterprise doesn't list chat files, generated files or chat artifacts independently, so the sequence is:

1. Page through List chats for chat metadata.
2. Call Get chat messages for each chat and read the `files`, `generated_files` and `artifacts` arrays on every message. Any of the three can be `null`.
3. Download each item by its `id`, or by `version_id` for artifacts.

Project-level uploads get their IDs from the project attachments endpoint instead. One exception exists: the artifacts that List code artifacts returns, such as Claude Docs documents, are listed directly by that endpoint.